Picture a company that registers one OAuth app this year and a second one later, both for signing in with Claude, a beta feature. A returning user who comes through the second app arrives with an identifier that differs from the one the first app received, which can produce a duplicate account. Staying on one production app for the integration's whole life avoids this. The identifier involved is `sub`, and it's specific to each app.